In a trip-itinerary builder, a side panel is meant to fill with Claude's reasoning as it happens. After a model change, the panel sits idle and then fills late, and the developer suspects a networking bug.

The panel shows thinking summaries, requested on the Claude API with `display` set to `"summarized"`, and their timing depends on the model. Some models stream the summary while Claude thinks. On Claude Opus 5.6 and Claude Sonnet 5.6, each `thinking` block's summary arrives after the reasoning in that block ends, and no request setting changes this. The panel has to tolerate a pause with no text, followed by the summary in `thinking_delta` events.

The level of detail varies too. On Claude Opus 4.6, Claude Sonnet 4.6, Claude Opus 4.5, and Claude Haiku 4.5, a summary's first few lines are more detailed than the rest.